**Q: I already have a credential working for the customer onboarding calls. I assume I reuse it to register the customer's bucket for Enterprise Frontier Safeguards?**

That's the wrong credential for this job. When you connect a customer's bucket for Enterprise Frontier Safeguards (EFS, in beta on Claude Platform) through the Admin API, authenticate with the credential used for customer-owned storage requests. Follow the authentication steps for your storage type, Amazon S3 or Google Cloud Storage, and leave the onboarding credential for onboarding calls.

The calls themselves are the same Admin API calls used for customer-owned storage. What changes are the settings for a customer's bucket, such as `user_profile_id` on `POST /v1/organizations/external_storage`.